**What to send, which model, what role: three JSON fields for embeddings**

An HTTP embeddings request to Voyage AI answers three questions. The text to embed goes in `input`, here an array of strings. The model goes in `model`, and the role of the text goes in `input_type`:

```json
{
  "input": ["Meeting notes", "Project plan"],
  "model": "voyage-4",
  "input_type": "document"
}
```

Two headers accompany this body: `Content-Type: application/json`, and `Authorization: Bearer $VOYAGE_API_KEY` with a MongoDB Atlas model API key. The destination is the Atlas Embedding and Reranking API at `https://ai.mongodb.com/v1/embeddings`, unless the key is geography-scoped and so uses its geography's endpoint.